Jun, a game tools programmer, was asked to try a new company proxy address. He exported it in his terminal, started Claude Code, and found requests still going to the old address he had saved months earlier.

The cause is precedence. When a shell export and the `env` block of a Claude Code settings file set the same variable, the settings-file value applies. Jun's old `ANTHROPIC_BASE_URL`, the address of his organization's LLM gateway, sits in `~/.claude/settings.json` and wins over this export:

```bash
export ANTHROPIC_BASE_URL=https://llm-gateway.example.com
```

To use the new address, he updates the value in the settings file's `env` block. The same rule covers a credential variable such as `ANTHROPIC_AUTH_TOKEN`. Running `/status` in a session shows which base URL and credential source Claude Code is actually using.